The `_meta.ui` fields `csp`, `domain`, and `permissions` belong together in an MCP App, on the content item that the server's `resources/read` handler returns. Claude ignores `_meta.ui` on the `resources/list` entry whenever `_meta.ui` is set on the content item. A developer who declares embedded site origins under `csp` on the content item should therefore put `domain` and `permissions` in that same object.